**Spotting discovery patterns that take days by hand**

Finding recurring themes in a large discovery production, such as milestones missed again and again or scope changes made without paperwork, can cost a legal team days of manual reading. A lawyer can shorten that work by combining their own legal judgment with a tool that draws together information from many documents. Claude does this, assembling a comprehensive chronology of the case and flagging patterns in the record. Its dates and citations need checking by the lawyer before use in briefs.